**Why port 443 must be open to Claude**

Port 443, reachable from the public internet, is what a remote Model Context Protocol (MCP) server must offer before Claude can use it by URL. Being able to reach the server from your own computer isn't the test, because Claude makes the connection from Anthropic's infrastructure. Confirm this access when you add the server to Claude as a custom connector.